When a help-channel discussion ends with a request that awaits approval, it can be moved into the ticketing tool without the requester filing it. The resulting ticket shows Claude as the filer and the owner as the assignee. This works only if the ticketing tool is connected, with write access, to the channel where the thread lives. The capability belongs to Claude Tag and is known as turning threads into tickets.